Claude's image search results come from Bing Image Search, but users' prompts aren't sent to Bing. Claude transforms a query into a generic search request and Bing works from that. One additional kind of data can follow: if a user clicks a URL associated with an image, anonymized click data is also sent to Bing.